A front-end developer at a recruiting agency embeds Zoom interviews in the company's website. A colleague asks for a button that controls Zoom's AI assistant from the page, and she cannot find a function for it.

According to the AI Companion reference in the partner-built Zoom plugin for Claude, in Anthropic's knowledge-work-plugins repository, the Zoom Web SDK doesn't expose direct AI Companion controls. Three things determine AI Companion behavior on the web: account settings, meeting settings and host controls. The Web SDK respects the meeting and account settings automatically.

What her page can do is check meeting info for AI-related settings by calling `ZoomMtg.getCurrentMeetingInfo` with a callback:

```javascript
ZoomMtg.getCurrentMeetingInfo(function(result) {
  console.log('Meeting info:', result);
});
```

The colleague's request belongs with whoever manages the account or meeting settings, or with the meeting host.